The ticket-triage skill in Anthropic's customer-support plugin provides initial auto-response templates by ticket category. Its Bug template acknowledges the specific impact, states the priority logged, gives a workaround if one exists and promises an update within the SLA (service-level agreement) timeframe:

```
Thank you for reporting this. I can see how [specific impact]
would be disruptive for your work.

I've logged this as a [priority] issue and our team is
investigating. [If workaround exists: "In the meantime, you
can [workaround]."]

I'll update you within [SLA timeframe] with what we find.
```

The How-to template instead gives a direct answer or documentation link, steps for more complex questions, and an invitation to follow up.